**Q: Our project turns on a Claude Code plugin whose key ends in `@` and a marketplace name I've never seen. I don't think I have that marketplace. Can I install the plugin anyway, and how would I even find out where it lives?**

Add the marketplace first, because it has to be on your machine before you install a plugin from it. Look for its source in the `extraKnownMarketplaces` setting of the project's `.claude/settings.json`, the setting that declares which marketplaces should exist. If it isn't there, ask the project's maintainer.

After adding it with `claude plugin marketplace add`, install from a shell in the project:

```shell
claude plugin install <name>@<marketplace> --scope project
```

Run `/reload-plugins` or start a new session to load the plugin.